`access_denied` shows up in two places in sign-up from a connector, a beta flow of signing in with Claude on Claude Platform, and the timing of the redirect differs. If the person declines on your permission screen (the page where they allow an OAuth client such as Claude), redirect directly to Claude's `redirect_uri` with `error=access_denied` and Claude's `state`. If your own sign-in request to `auth.claude.com` returns `access_denied`, show your login page first and send that redirect only when the person cancels.